Chats, projects, and files that a team keeps in Claude can be encrypted with the organization's own key. Anthropic performs the encryption, while the key itself is provisioned in the organization's AWS KMS, Google Cloud KMS, or Azure Key Vault. These three kinds of content are examples of the certain data covered by the customer-managed encryption key feature, known as CMEK. Eligible Enterprise and Claude Platform organizations decide whether to enable it.